Four contributors to the Model Context Protocol (MCP) compare their drafts. One is adding a protocol feature, one is writing advice for the community, one wants to alter how the project operates, and one has built an add-on to the protocol. All four are writing a Specification Enhancement Proposal (SEP), MCP's design document for a feature or process, and each draft matches a different SEP type.

- **Standards Track** fits the first. It covers a new protocol feature or implementation, or an interoperability standard supported outside the core specification.
- **Informational** fits the advice. It covers a design issue or guidance for the community, with no new feature.
- **Process** fits the third. It covers a process surrounding MCP, or a change to one.
- **Extensions Track** fits the add-on. It covers a protocol extension.